**Three questions before keeping a sampling setting**

Does the upgraded code still send API version `2023-06-01`? Is the Claude API call pinned to an older model? Does the code visibly rely on the setting? These questions decide the fate of `temperature`, `top_p` and `top_k` when a Python project adopts `anthropic` 1.x, where they no longer work as SDK call arguments. A single "no" means the parameter is removed. Three "yes" answers allow it to travel in `extra_body`, and that reliance is a decision the project owner holds.